The in-app prompt to request more appears for a Claude Enterprise member who has reached their spend cap, the monthly limit at which their usage is paused. A request made through this prompt routes to the organization's Admins and Owners. They decide the outcome by approving or denying it, and an approved request lifts the limit so the member can use Claude again.